Two Claude API replies can both lack any handover marker in `content` and still come from different models. With the server-side fallback beta, look at `usage.iterations` to tell them apart. In one reply the list has no `fallback_message`, which means the model you requested wrote the answer. In the other, `fallback_message` appears and the requested model has no entry, which is sticky routing: a later turn served directly by the fallback model that answered before. Neither reply contains a `fallback` block. For the author's name in both cases, read the top-level `model` field.